The approval prompts in a freight-tracking app show up late, or not at all. Its developer displays them only once the agent has come to a full stop, yet the agent appears busy while one of its actions sits unanswered.

This happens in Claude Managed Agents (beta) when the agent has workflow runs open or the session has async tools, which let the agent continue while a call waits for your answer. A tool call can then wait for confirmation while the session's status remains `running`, so `session.status_idle` is the wrong trigger.

React to the tool call events instead. Whenever an `agent.tool_use`, `agent.mcp_tool_use` or `agent.custom_tool_use` event arrives, read its `evaluated_permission`. If the value is `ask`, show the prompt and send a `user.tool_confirmation` with that event's ID in `tool_use_id` and a `result` of `"allow"` or `"deny"`.